**Tally in the Claude marketplace**

Tally is a plugin in the Claude marketplace, listed at claude.com/marketplace/plugins/tally under the tagline "Create beautiful forms." Its purpose is to create Tally forms faster with AI, and the listing offers an "Add to Claude" link.

The listing describes a short working method. A person states what they need in plain English, and the app produces clear, well-structured questions that are ready to use right away. By the listing's account, this takes a user from an idea to a ready-to-build form in seconds while keeping the workflow simple and efficient. That timing is the listing's own claim.

Four kinds of form are named as a good fit for the plugin: surveys, feedback forms, applications and registrations.

The plugin comes with 24 tools, each shown in the listing by name. Seven of them, judging by those names, concern a whole form or the workspace around it rather than a single part of a form:

- `create_new_form`
- `load_form`
- `list_forms`
- `list_workspaces`
- `publish_form`
- `set_form_title`
- `update_settings`

The other 17 tools carry names that refer to blocks, pages, questions, logic, column layout, branding, custom CSS, submissions, insights and documentation.